"Content policy enforcement with Claude" is a cookbook in Anthropic's claude-cookbooks GitHub repository, stored in the directory `capabilities/content_moderation/`. It shows how to turn a written content policy into rules that a program can enforce. The place to begin is the notebook `guide.ipynb`. That notebook is fully executed, so a reader can go through its outputs without running anything.